**Commands that read plugin settings**

The `plugin-settings` skill in Anthropic's plugin-dev toolkit shows that a Claude Code plugin command can customize its behavior from a settings file. Its example command allows the Read and Bash tools, checks that the `.claude/` settings file exists, reads it with the Read tool, parses the YAML frontmatter and applies the settings to its processing.

```markdown
---
description: Process data with plugin
allowed-tools: ["Read", "Bash"]
---

# Process Command

Steps:
1. Check if settings exist at `.claude/my-plugin.local.md`
2. Read configuration using Read tool
3. Parse YAML frontmatter to extract settings
4. Apply settings to processing logic
5. Execute with configured behavior
```